When an attacker with root, or with the account MCP Inspector v2 runs under, is a threat you cannot accept on a machine or in a container, choose an OS keychain or the memory store (`MCP_INSPECTOR_SECRET_STORE=memory`). An encrypted file does not help against either. It merely requires that two things leak instead of one, and a key stored in the same backup, volume or repository as the secrets leaks together with them. That is all that encrypting `secrets.json` provides.